**Q: We ship a Zoom integration on both iPhone and Android. The logging setup uses the same init class and fields on both, correct?**

Not quite: both set `enableLog = true`, but the class names and the second field shown differ. The SDK logs reference in the Zoom plugin for Claude (Anthropic's knowledge-work-plugins repository) uses `MobileRTCSDKInitParams()` on iOS, with a file prefix for the logs:

```swift
let initParams = MobileRTCSDKInitParams()
initParams.enableLog = true
initParams.logFilePrefix = "zoom_sdk"
```

For the Android SDK it uses `ZoomSDKInitParams()` and sets `logSize`, which is measured in MB:

```kotlin
val initParams = ZoomSDKInitParams().apply {
    enableLog = true
    logSize = 5 // MB
}
```

So the iOS example sets `logFilePrefix` to `"zoom_sdk"`, while the Android example sets a log size of 5 MB.